A developer who maintains a fleet of internal Model Context Protocol (MCP) servers has an idea for the specification release after the upcoming one. She assumes nobody will think about it until the upcoming release ships, so she plans to wait.

SEP-3398 (Release Cycle Updates), an MCP process proposal created 2026-09-17 and accepted 2026-10-14, puts that work earlier. Planning for the following release starts 2 months before the current release, while the current one is still being stabilized. Counted from the other end, that is 8 months before the following release. The planning period ends on the day the current release is published, and on that same day the Core Maintainer review window for the next cycle opens. If she wants to follow the priorities for the later release, the two months before the current release day are when they are being planned.